**A coworker says Claude Science can double-check itself automatically. What does that do, and is it free?**

Your coworker means auto-review. With it on, Claude checks its work when it finishes an analysis in which it ran code. The review compares Claude's answer, figures, and files with the code and output behind them. Claude then tries to fix serious mistakes, which can mean running code again.

It has a cost. Each review, and any fix that follows, counts toward your usage, so auto-review draws down usage faster, including usage credits. The feature is off by default, and on Team and Enterprise plans an Owner needs to allow it before you can use it.